**What SQL do I hand our DBA to set up Postgres for a self-hosted Claude Managed Agents server on Kubernetes?**

Three statements create the role and the database. First generate a password:

```bash
openssl rand -hex 32
```

Next, connect to the database server (PostgreSQL 16 or later) as an administrator, for example with `psql`, and run this with the generated password in place of `...`:

```sql
CREATE ROLE cma_server LOGIN PASSWORD '...';
GRANT cma_server TO CURRENT_USER;
CREATE DATABASE cma_server OWNER cma_server;
```

Both the role and the database are named `cma_server`. The schema is applied later by the `cma-server` Helm chart from the release archive, which you request through your Anthropic account team. The same password goes into the Kubernetes Secret `cma-server-db` as `PGPASSWORD`.